Sellers who want Etsy keywords that match both a product and an occasion, whether Christmas, Valentine's Day, Mother's Day, Halloween or another season, can get them through the Seasonal Planner for Etsy plugin for Claude. Estimated searches accompany the keywords when the user is signed in. Among the plugin's five skills, the one responsible for this keyword search is season-keywords.